For a university department, a developer is making an all-round helper in Java that staff can hand any odd job. He is tempted to give it internet access just in case. With Claude Managed Agents (Java SDK, `client.beta()`), the rule for the `web_fetch` and `web_search` tools is to set `enabled` to true only when the job as described needs the web. A general-purpose or open-ended job like this one keeps them off, and the user is told how to switch them on.

```java
BetaManagedAgentsAgentToolset20260401Params.builder()
    .addConfig(BetaManagedAgentsWebFetchToolConfigParams.builder().enabled(false).build())
    .addConfig(BetaManagedAgentsWebSearchToolConfigParams.builder().enabled(false).build())
    .build()
```

That toolset is passed to `.addTool(...)` when the agent is created. If the department later describes a job that needs the web, such as looking up current conference dates online, `.enabled(true)` is the appropriate value for that job.